**Q: I'd like to avoid writing an intermediate file by hand. My Python script prints JSON to stdout, and I want `ant` to send it to the Claude API. What's the idiom?**

Store the output in a shell variable, then hand it over with a here-string (bash and zsh):

```sh
body=$(python3 gen.py) && ant ... <<<"$body"
```

The script finishes before Anthropic's `ant` CLI starts, which matters because `ant` waits at most 10 ms for stdin and a direct pipe from a running script can miss that window. The `&&` keeps `ant` from running when the script fails.

One case needs a different last step. A here-string can put the body in a temp file, so when a required field holds a secret, such as `auth` on `beta:vaults:credentials create`, send it with `printf '%s' "$body" | ant ...`.